Fatima, a business analyst at a furniture retailer, must read through the rules pulled out of an old ordering system. She knows that one discount check was pasted into many files, and she dreads reviewing it again for every copy.

Rule extraction in the code-modernization plugin for Claude Code is proportional, according to the changelog for version 1.0.0. That word covers two behaviors. When the same rule is found in several files, it is folded into one, so the repeated discount check reaches Fatima as a single rule. The number of rules also follows the size of the code, so the length of her list depends on how much code the plugin was pointed at.